Value encoding is a mandatory client step in SEP-2243, the Model Context Protocol (MCP) proposal that standardizes HTTP headers for the Streamable HTTP transport (created 2026-02-04, Final). When a tool's schema marks a parameter with `x-mcp-header`, the client mirrors that parameter's value into an `Mcp-Param-{Name}` header, and it MUST encode the value first. Two purposes are given for the rule: safe transmission and prevention of injection attacks. The SEP reflects the design as accepted, and the current MCP specification is authoritative for later changes.